Claude Cookbooks (anthropics/claude-cookbooks) offers five `make` targets as development commands, covering formatting, linting, checking, fixing and testing. Its CLAUDE.md also lists four commands that call the tools directly through uv, three of them running ruff and one running pre-commit on all files.

```bash
make format        # Format code with ruff
make lint          # Run linting
make check         # Run format-check + lint
make fix           # Auto-fix issues + format
make test          # Run pytest
```

```bash
uv run ruff format .           # Format
uv run ruff check .            # Lint
uv run ruff check --fix .      # Auto-fix
uv run pre-commit run --all-files
```